**Paging and caching a list of MCP resource templates**

When a Model Context Protocol (MCP) client asks for a server's URI templates, the reply also carries paging and caching information. In the example given for specification version 2026-07-28, the cursor for the following page arrives as `nextCursor`. Caching information arrives as `ttlMs` and `cacheScope`, set there to `300000` and `"public"`:

```json
{
  "resultType": "complete",
  "resourceTemplates": [
    { "uriTemplate": "file:///{path}", "name": "Project Files" }
  ],
  "nextCursor": "next-page-cursor",
  "ttlMs": 300000,
  "cacheScope": "public"
}
```

The templates themselves sit in `resourceTemplates`, next to `resultType: "complete"`. This object is the `result` of a `resources/templates/list` request.